**Q: Our app needs to hand users a finished slide deck. Can the Claude API do that, or do I have to write the PowerPoint-building logic myself?**

Look at pre-built Agent Skills before writing it yourself. These are packages of specialized expertise that Anthropic offers through the Claude API, and they extend what Claude can do in areas such as document creation, data analysis, and file processing. Generating a PowerPoint presentation is a standard example. The workflow has three parts: you enable the Skill, send a request describing the deck you want, and then access the file that was generated. A request such as a five-slide presentation on renewable energy is the sort of task the PowerPoint Skill is built to handle.